**Q: A colleague told me that from March 2026 our Zoom Meeting SDK app needs authorization to join meetings outside our own account. Did I hear that correctly?**

You did. The zoom-meeting-sdk-windows skill, in the partner-built Zoom plugin in anthropics/knowledge-work-plugins, states that beginning March 2, 2026, apps joining meetings outside their account must be authorized. The skill says to use one of three tokens, each passed in JoinParam:

- An App Privilege Token (OBF), passed as `app_privilege_token`, which the skill recommends for bots.
- A ZAK token (Zoom Access Key), passed as `userZAK`.
- An On Behalf Token, passed as `onBehalfToken`, for specific use cases.

The requirement as stated covers meetings outside the app's own account.